**Forward proxy on our network. When may I skip its setup for an MCP tunnel install, and when do images need rebuilding?**

The default for a Claude Enterprise MCP tunnel is to set up the forward proxy first, ahead of the install. There are two exceptions. You skip it if you already did it for this same install, and you skip it when you follow the procedure for adding a host, because that procedure copies the first host's files.

Rebuilding depends on the release. If the images that you built for the forward proxy came from a release other than the one you're now verifying with cosign, build them again on the release being verified.